Every Monday, a finance analyst named Owen has Claude Desktop compile a sales summary automatically. After IT changed the company's default model, he wonders whether his weekly job will switch models and cost more.

It can. In Claude Desktop on third-party (3P), a scheduled task saved with **Default model** may use the new default starting with its next run, and that may raise the cost. The default is the first entry in the administrator's `inferenceModels` list.

One detail applies in the Claude tab: such a task tracks the user's own model choice, unless `alwaysStartWithDefaultModel` is `true`. If the administrator's change didn't replace Owen's choice, for example because he picked a gateway alias, his task keeps its model. To pin the summary to one model, Owen selects that specific model in the task instead of **Default model**.